Three short tests give an early read on a Zoom Video SDK app for Windows. One issues a token and completes the join flow a single time from end to end. Another runs audio and video publish-subscribe operations and looks for the expected callbacks. The last leaves and rejoins, checking that no listener or stream state has leaked. The partner-built Zoom plugin in Anthropic's anthropics/knowledge-work-plugins repository calls these the "Quick Probes" of its Video SDK Windows runbook.